The StockPilot eval CLI is the command-line tool that runs the 12 eval tasks in Anthropic's StockPilot workshop on decomposing an inventory agent:

```bash
uv run evals --agent starter --task <subset>
```

Two parts of its output matter when interpreting a run. The summary line carries a reference range, which tells a participant whether the score is normal LLM variance or a real problem. Failures come with a Why column, and the workshop says that column "is the thing to read."